**Comparison: delegated threads and workflow run threads**

Two kinds of child thread can appear in one Claude Managed Agents session (beta, `managed-agents-2026-04-01`). A thread is a context-isolated event stream with its own history. A *delegated* thread belongs to a roster agent that the coordinator called. A *run* thread is created by the server when a dynamic workflow run needs one. Both have the type `session_thread`.

| | Delegated thread | Run thread |
|---|---|---|
| `workflow_run_id` on the thread and on its `session.thread_created` | `null` | The run's ID |
| `agent` | The agent's snapshot | A snapshot, or an inline agent |
| List, read, stream | Yes | Yes |
| Counts toward the 25-child-thread limit | Yes | No |

The `agent` row needs care. When a workflow uses an agent from `workflows.predefined_agents`, the run thread shows that agent's snapshot exactly as a roster thread would, so `workflow_run_id` is the sole way to separate the two. When the workflow defines its own agent, `agent` has `type: "inline"` and displays the `name`, `description` and `system` that the workflow supplied. Its remaining fields show what it runs with, and `id`, `version` and `multiagent` are absent, so code that reads `agent.id` unconditionally breaks on these threads.

Run threads are for observation. A client cannot send one input or interrupt it by its ID; stopping a run's threads means asking the agent to stop the run. Archiving is also out of the client's hands while the run is open: the request fails with a 400 whose `error.details.error_code` is `"workflow_run_open"`, except when the server has archived that thread already. Manual archiving isn't needed in any case, because the server does it.